**Two request types that go quiet together**

A back end may notice that Claude API requests sent with stored customer access tokens no longer bill those customers, and that requests sent under the service account it has always used don't bill them either. In Linked billing (beta), both effects appear shortly after the app is given a different operator service account, the account that is allowed to bill linked customers. The back end needs to switch over and authenticate as the newly selected account. Confirm that this account belongs to the app's default workspace, because membership there is required.